**`worktree.sparsePaths` in Claude Code**

`worktree.sparsePaths` checks out only the directories a task needs when Claude creates a worktree. With the three entries below, each worktree contains `.claude/`, `packages/api/`, and `packages/shared/`. Root-level files are present too, although the list does not name them.

```json
{
  "worktree": {
    "sparsePaths": [
      ".claude",
      "packages/api",
      "packages/shared"
    ]
  }
}
```